The default workspace limit for an organization on Claude Platform is 1,000. The figure is relevant to multitenant applications on the Files API, because the recommended way to isolate tenants' files is a separate workspace for each tenant, so the number of available workspaces bounds the number of tenants isolated this way. The limit is a default, and an organization that needs more than 1,000 workspaces contacts its account team.